A teacher named Callum reworked the saved instructions that Claude uses for his quizzes, and the new wording gives worse results. He made no backup and assumes yesterday's text is gone.

With Claude Desktop on third-party (3P) 20.10192.0 or later, he can get it back. Each save of a skill or an uploaded plugin keeps the version that it replaces on the device. Callum opens the skill's **Files** tab and uses **Roll back**.

The history has limits. Claude Desktop keeps up to 20 earlier versions of each skill or plugin, and fewer if they take up more than 1 GB. Before version 20.24353.0, that size limit is 200 MB. Callum shouldn't delete the skill in order to start over, because deleting a skill or plugin deletes its earlier versions too.